Chartography scores reported by Anthropic for Claude Platform cost comparisons cover Surge AI's complete 100-question set, run in the standard cloud sandbox of Claude Managed Agents. They are meant for comparing Anthropic's configurations with each other. The published leaderboard is not a valid reference, since Claude Sonnet 4.6 graded in place of the reference judge and the models had tools. The Claude Opus 5.5 system card is not one either, because its Chartography results use a different grader and `max` effort. Runs of one configuration spread by up to 10 points.